The head of IT at an engineering consultancy can explain in a sentence what risky use of Claude looks like at her firm. She wants that sentence to become a working rule whose alerts reach the security tools her team already watches.

Rubrik Agent Cloud integrates with the Claude Compliance API, Anthropic's interface for monitoring Claude activity from security platforms, to help organizations control how Claude is used at work. Her team can see who is using Claude, review activity when needed, and flag risky behavior. With Rubrik SAGE, they create natural-language policies that route alerts to their security tools.

The API is offered to Claude Enterprise plans and Claude Platform customers. On Claude Enterprise, she asks the Primary Owner to enable it from Organization settings > API, because an Owner sees the page without the toggle. After a key is created, the Rubrik setup guide completes the connection.